# Design note: other organizations on a computer with allowedAdminConsoleOrgUUIDs

**Scope.** Claude Code on computers whose managed settings (deployed by the admin to the computer) list an organization in `allowedAdminConsoleOrgUUIDs`, so that the computer follows that organization's Enterprise Admin Console and developers can keep an API key.

**What gets refused.** A sign-in to a different organization that's managed in the console is refused. Logins to claude.ai or Claude Console, and API keys, are not.

**The gap.** Until a developer signs in to the admin's organization, other credentials can bring in another organization's server-managed settings, which are the settings that organization supplies to Claude Code. A Team or Enterprise login can do this, and so can a Claude Console organization's login or API key.

**The limits.** When that organization is absent from the list, Claude Code 2.1.337 and later limit its settings by session type:

| Session | What happens to the unlisted organization's settings |
| - | - |
| `claude -p`, the Agent SDK, the VS Code extension | Only the restrictions apply. Hooks, environment variables, helpers, plugins, and allow rules don't. |
| Interactive terminal | They replace the computer's managed settings, such as its hooks and deny rules. |
| Every session | The MCP servers that they define aren't loaded. |

In the interactive case, a prompt isn't guaranteed. Claude Code asks the developer beforehand only when the settings contain something that needs approval, hooks or environment variables for example, and the developer hasn't already accepted it.

**Older versions.** Before Claude Code 2.1.337, none of these limits exist.